**Q: Which model does the Bedrock prompt tutorial run on?**

The Bedrock Edition of Anthropic's Prompt Engineering Interactive Tutorial, in the anthropics/courses GitHub repository, uses Claude 3 Haiku. The tutorial's README described Claude 3 Haiku as Anthropic's "smallest, fastest, and cheapest model". It also said that Anthropic had two other models, Claude 3 Sonnet and Claude 3 Opus, which were more intelligent than Claude 3 Haiku, with Claude 3 Opus the most intelligent of the three. Those comparisons are Anthropic's description of its lineup at the time the README was written.